**Briefing: gates and confirmations in the nextflow-development workflow**

**Subject.** The nextflow-development skill belongs to the Bio-Research plugin in Anthropic's knowledge-work-plugins GitHub repository and guides Claude through running nf-core sequencing pipelines.

**Who it serves.** The target users are bench scientists and researchers without specialized bioinformatics training. Their need is large-scale omics analysis, specifically differential expression, variant calling or chromatin accessibility analysis.

**Sequence.** The checklist runs from Step 0 through Step 6 in this order: acquire data (only if it comes from the public GEO/SRA sources), check the environment, select a pipeline, run the test profile, create the samplesheet, configure and run, and verify outputs.

**Steps that must pass.** Two steps are marked as mandatory passes, the environment check at Step 1 and the test profile at Step 3. The test profile validates the environment with small data and has to succeed before real data is used. Its general form, followed by the rnaseq instance, is:

```bash
nextflow run nf-core/<pipeline> -r <version> -profile test,docker --outdir test_output
nextflow run nf-core/rnaseq -r 3.22.2 -profile test,docker --outdir test_rnaseq
```

Success is judged by the presence of the MultiQC report and by a completion line in the Nextflow log. For the general form above, the checks are:

```bash
ls test_output/multiqc/multiqc_report.html
grep "Pipeline completed successfully" .nextflow.log
```

A failed test sends the user to references/troubleshooting.md.

**Points where Claude asks the user.** The checklist marks pipeline selection at Step 2 and the genome at Step 5 for user confirmation. Public datasets add an earlier decision point in Step 0. Once study information has been fetched, Claude is to confirm which sample subset to download, if the study holds multiple data types, along with the suggested genome and pipeline. Only then does the workflow continue to the environment check.